Token budgets and tools for exploring coding agents, and for getting those agents to work well, were offered to staff as an investment in them. According to Andy Fang, that framing is what landed with people. He would not call the company perfect, though he thought it was definitely moving people along the curve. The company is DoorDash, and Fang, its co-founder and CTO, gave this account to Claude Code creator Boris Cherny in Anthropic's Office Hours series.